**Several environments: do I stop the dispatcher once or for each?**

*We run self-hosted Claude Managed Agents on Kubernetes with more than one environment, and we're about to swap in a restored database.*

Repeat it per environment. The dispatcher is the component that manages sandboxes; scale it to zero, wait for its running pods to go away, then delete the sandbox pods. Put each environment's namespace after `-n` (the example uses `cma`):

```bash
kubectl -n cma scale deployment cma-dispatcher --replicas=0
kubectl -n cma wait --for=delete pod -l anthropic.com/role=dispatcher \
  --field-selector=status.phase=Running --timeout=2m
kubectl -n cma delete pod -l anthropic.com/role=sandbox
```

The wait times out after two minutes. When every environment is done, stop the servers, and rename the databases after that. Swapping earlier can cost newer sessions their files before you copy them.